**Q: I added a text block to my `zoom` results, same trick as for screenshots, and there's still no tab list in what Claude reads. What am I missing?**

Nothing on your side. In the Claude API's browser use tool (`browser_toolset_20260801`), a `zoom` result never gets the Tab Context footer, the list of open tabs that the API renders from your `browser_state` block. Adding text fixes the image-only `screenshot` case, but `zoom` is excluded whether or not the block is present. Download lines from `state_changes` do still render on `zoom` results.

One more case behaves similarly. If the block's `tabs` array is empty and the call carried no `tab_id`, the API skips the footer because it has no tab to name.